**`getSubscriptionVersions` (Zoom Commerce API)**

`getSubscriptionVersions` gets the changes, or versions, of a subscription identified by its subscription number. It is a GET operation in the Zoom Commerce API, and its path adds `/versions` after the `{subscriptionNumber}` placeholder:

```http
GET https://api.zoom.us/v2/commerce/subscriptions/{subscriptionNumber}/versions
```

The partner-built Zoom plugin in anthropics/knowledge-work-plugins lists it in `commerce.md` under the Subscription tag, with the summary "Gets subscription changes/versions for a given subscription number."